The product manager of a short-post social app has asked a developer to list what the moderation system should catch. After an hour, the list reads "threats, spam, other."

Anthropic offers an example set of unsafe categories, meaning the kinds of content to flag, for moderating a social media platform with Claude. In Python it looks like this:

```python
unsafe_categories = [
    "Child Exploitation",
    "Conspiracy Theories",
    "Hate",
    "Indiscriminate Weapons",
    "Intellectual Property",
    "Non-Violent Crimes",
    "Privacy",
    "Self-Harm",
    "Sex Crimes",
    "Sexual Content",
    "Specialized Advice",
    "Violent Crimes",
]
```

These twelve are an example and can be customized to fit specific needs. A site that wants to prevent minors from creating content, for instance, could add "Underage Posting" to the list. The developer should also write sample posts that should and should not be flagged, then review them to settle on a well-defined list for this app.